**`message_start` versus `message_delta` in Claude streaming**

`message_start` is the event that opens a streamed Claude Messages API response, and its `stop_reason` is `null`. `message_delta` is the event that supplies the actual value, such as `end_turn` or `max_tokens`. No other event type provides `stop_reason` at all. A client that copies the field from `message_start` ends up holding `null` and has no information on whether Claude finished, hit a limit, or called a tool.